Rafael's logs show his Claude agent probing a unit-conversion tool with one input format after another until something works. He has been patching this by adding hints to individual user prompts.

Agent feedback in the sample report of the Claude Cookbook "Tool evaluation" recipe (September 2025, Python, model set to `claude-sonnet-4-6`) pointed at the tool's own description. After working with an undescribed `calculator` tool, the agents recommended a clear description that states which syntax is supported, which libraries or functions are available, and what the limitations are. They also asked for examples of supported operations and for documented syntax for special operations such as exponentiation, so that the model avoids trial and error.

For Rafael, that means writing accepted formats, unsupported cases and a few sample inputs into the tool description, then running the recipe's evaluation to read the call counts and Feedback.